**Shipping a new system prompt to an existing Managed Agents agent**

Adding a routing rule to a triage agent in Claude Managed Agents takes one API call and moves the agent from v1 to v2. The caller supplies the version the agent is currently on together with the new prompt text, and reads the new number from the response. In the Python SDK that call is `client.beta.agents.update`.

```python
V2_SYSTEM = V1_SYSTEM + "\n\nROUTING RULE: If the ticket text mentions rate limits, route to api-platform."
agent = client.beta.agents.update(AGENT_ID, version=agent.version, system=V2_SYSTEM)
# agent.version is now 2
```

`V1_SYSTEM` is the original prompt and `AGENT_ID` is the agent's `id`. No approval step gates this call.